**For a company holding Legacy ZDR plus a BAA, is a fresh workspace enough for Enterprise Frontier Safeguards, or does it take more?**

It takes a new organization. A company that has both a Business Associate Agreement (BAA) with Anthropic and Legacy Zero Data Retention (ZDR) should use Enterprise Frontier Safeguards (EFS), which is in beta, in a new organization. Leave the current organization's status alone: do not confirm that it is free of protected health information (PHI), whether in the Verification Portal or through your account team. The usual limit still applies in the new organization. EFS is not HIPAA-eligible and is not covered by the BAA, so no PHI may go to a workspace that uses EFS.